The `group_by[]` query parameter of Get Chat Project Usage in the Claude API breaks projects out per member with `user_id` or per RBAC group with `rbac_group_id`. It accepts at most 100 entries, and an unsupported dimension returns 400. Grouped rows carry the requested dimension values as additional fields, and they paginate through `next_page` just like ungrouped responses. The endpoint requires a Claude Enterprise plan and the `read:analytics` scope.

```
GET /v1/organizations/analytics/apps/chat/projects?group_by[]=user_id
```